**Q: For a usage dashboard on the TypeScript Agent SDK, do I add thinking tokens on top of output tokens? Also, `thinking_tokens` always read 0 for me, so I figured it wasn't supported.**

Don't add them. `thinkingTokens`, which Claude Agent SDK for TypeScript 0.3.257 added to `ModelUsage`, is a subset of `outputTokens`, so summing the two would count thinking twice. Show it as a share of the output total instead.

The zero you saw was a bug rather than a missing feature. On result messages, `usage.output_tokens_details.thinking_tokens` reported 0 instead of the session's real count, and version 0.3.257 fixed that as well. Upgrade to 0.3.257 or later to get both the new field and the corrected count.